**Does a plugin made with Create with Claude get listed publicly?**

*I just built a plugin through the Create with Claude option on claude.ai and saved it. That means it's in Anthropic's plugin directory now, right?*

No, saving it doesn't list it. A plugin you make with **Create with Claude** is meant for you, its creator, and it lives on your own account. Anthropic's directory reads plugins from a GitHub repository, so a plugin that exists only on your account can't be submitted as it is. To get a listing later, ask Claude in the same conversation for the plugin as a folder, check its files, push it to a public GitHub repository, and go through the normal submission route.